**Create key** in the AWS KMS console leads through six screens when making a key for Claude customer-managed encryption keys (CMEK):

1. **Configure key:** Symmetric, Encrypt and decrypt, and under Advanced options, key material origin KMS and Single-Region key.
2. **Add labels:** an alias such as `anthropic-cmek`.
3. **Define key administrative permissions:** nothing selected.
4. **Define key usage permissions:** nothing selected.
5. **Edit key policy:** the whole policy is replaced.
6. **Review:** click **Finish**.